Protection against destruction is on without being requested for many resources in the Anthropic Terraform provider. A newly declared service account has it, and so does a federation rule brought in by import or a workspace that an earlier provider build created. Types that behave this way include `anthropic_federation_rule`, `anthropic_skill`, `anthropic_service_account`, and `anthropic_workspace`. Their Terraform Registry pages show the responsible argument, `deletion_protection`, whose default value is `true`.